Six hundred grant applications are waiting for a first read at a small foundation, and its Python developer wants one script that submits the batch and watches it through. Claude Managed Agents (beta) fits: with dynamic workflows, the agent can start a workflow run, which handles work with many pieces, and the client follows it on the session's event stream.

Order matters in the client. Open the stream first, and send the request only once it is open:

```python
with client.beta.sessions.events.stream(session.id) as stream:
    client.beta.sessions.events.send(
        session.id,
        events=[{"type": "user.message", "content": [{"type": "text", "text": task}]}],
    )
    for event in stream:
        print(event.type)
```

Here `task` is the text of the request. The loop then tracks each run from `workflow_run.created` to `workflow_run.status_ended`. The SDK sets the `managed-agents-2026-04-01` beta header on these calls automatically.